**Can my app volunteer a fresh view of the page so Claude doesn't spend a whole extra turn asking for one?**

Yes. With the Claude API's browser use tool (`browser_toolset_20260801`), you may attach your own observation, either a new screenshot or an accessibility tree, as an extra content block on the last result of a batch (a turn with several calls). That saves a round trip.

Check where you put it. A tab-management result (`new_tab`, `switch_tab`, `close_tab`, `list_tabs`) must be exactly one `browser_state` block, so attach the observation to the last result that isn't one of those.

This is optional, and a screenshot after every call isn't required. Supported models such as `claude-opus-5-5` typically finish a batch with their own observation call: `screenshot`, `read_page`, or `get_page_text`.